An IT administrator expected routing hints from Claude Code in her proxy's logs and finds none, although everyone runs v2.1.273 or later, which gateway hint headers require.

Whether the hints are sent depends on the destination. A direct connection to the Anthropic API gets them by default. A custom base URL doesn't, because a proxy that rejects unknown headers would fail the request. Any other backend, including Amazon Bedrock, Google Cloud's Agent Platform, Microsoft Foundry, and Claude Platform on AWS, gets them only when `CLAUDE_CODE_GATEWAY_HINT_HEADERS=1` is set.

She turns them on for all developers in the `env` block of managed settings:

```json
{
  "env": {
    "ANTHROPIC_BASE_URL": "https://llm-gateway.example.com",
    "CLAUDE_CODE_GATEWAY_HINT_HEADERS": "1"
  }
}
```

Setting the variable to `0` stops the headers on every connection, including a direct one.